Fresh out of a nursing program, Anjali has a resume and no idea what to do first. She wants a starting point that the rest of her search can build on.

In the Recruiter BFF plugin, a free job search plugin in the Claude marketplace, that starting point is the job-search-setup skill. According to the plugin's listing, it sets up the user's job search, starting from their resume, and builds the searches that every other Recruiter BFF skill reuses. The find-jobs skill, for instance, scans against the user's saved searches. The listing says job-search-setup is used when a person says something like "set up my job search" or "help me start a job search," so Anjali could begin with either phrase.